Zero or one tool call per response is the right behavior when Claude should be free to reply in plain text but should never request two tools at once. In the Claude API, a developer gets this by keeping the default `tool_choice` type, `auto`, and setting `disable_parallel_tool_use` to `true` within that same `tool_choice` object.